Three colleagues at a publishing house disagree about their Java 8 catalog service. One wants Java 17, one wants it in another language, and one wants to redesign it entirely.

The Code Modernization plugin for Claude Code has a word for each. Uplift means a newer version of the same technology, transform means a rewrite in another technology, and reimagine means a rebuild on a new architecture:

```
modernize-uplift <name> [source-version] [target-version]
modernize-transform <name> [module] [target-stack]
modernize-reimagine <name> [target-vision]
```

An uplift is driven by the delta catalog, the list of things the newer version breaks that this particular code actually uses. It keeps the code and fixes only those breaks. If the delta catalog shows that an uplift would rewrite most of the code, the command says so and points to `transform`.